Anthropic's Verification Portal, where organizations apply to Anthropic programs, keeps an end customer on its own pages after they link a Claude Platform user profile to their organization. It doesn't send them back to the product that gave them the enrollment link. The platform covers that gap in its own interface by telling the end customer to come back once they have finished in the portal.